`stream.text_stream` is the iterator at the center of the basic synchronous streaming pattern in the Anthropic Python SDK for the Claude API. The stream is opened in a `with` statement on `client.messages.stream(...)`, which takes `model`, `max_tokens` and `messages`. An ordinary `for` loop then receives each piece of text, and `print(text, end="", flush=True)` writes it out with no newline between pieces.

```python
with client.messages.stream(
    model="claude-opus-5-6",
    max_tokens=64000,
    messages=[{"role": "user", "content": "Write a story"}]
) as stream:
    for text in stream.text_stream:
        print(text, end="", flush=True)
```